Three values, and no others, can describe the state of an async tool call's result in the Claude Messages API: `"running"`, `"completed"` and `"failed"`. They go in the `status` field of the `tool_result` block. A near synonym is rejected, as in this example:

```json
{
  "type": "tool_result",
  "tool_use_id": "<id of the tool_use block>",
  "status": "success",
  "content": "Upload finished."
}
```

Changing `"success"` to `"completed"` fixes that block. Left as it is, the request comes back as a 400 with the text `Input should be 'running', 'completed' or 'failed'`.